**"Quick search" grep commands in `SKILL.md`**

A "Quick search" heading in `SKILL.md`, the main file of an Agent Skill, introduces grep commands for finding specific metrics. It can be added to a Skill whose reference material is split into one file per domain. Each command pairs a search term with the reference file of the matching domain, as the BigQuery data analysis example shows:

````markdown
## Quick search

Find specific metrics using grep:

```bash
grep -i "revenue" reference/finance.md
grep -i "pipeline" reference/sales.md
grep -i "api usage" reference/product.md
```
````